**Contents of an `anthropic.session.turn` span**

*What's nested inside a turn span in Claude Managed Agents OpenTelemetry traces?*

A turn span covers one agent turn in a session. Under it you'll find:

- An `anthropic.model_request` span for each model request.
- A tool span for each tool that the Claude API runs, such as `anthropic.tool_use bash` with `gen_ai.tool.name` = bash. There are some exceptions, which the tool span entry of the OpenTelemetry span reference lists.
- A span for each outcome evaluation.

A turn can also hold another `anthropic.session.turn` span, for a turn on a different thread, with model requests of its own. One possible order is a model request, a `bash` tool use, a nested turn on another thread, and a last model request.